**Where the credential script should live**

Marisol manages laptops for an architecture firm. A colleague wrote a small script that prints a credential, and for the pilot he dropped it in each person's Downloads folder. She now has to roll out Claude Desktop 3P properly.

With the Enterprise Admin Console, which Anthropic hosts for managing Claude Desktop 3P configuration, secrets are supplied by a helper script instead of being typed into the console. The console stores the script's path, not the script. Install the script on every device, in a folder that only administrators can change, and enter its full path in the field that matches the secret's purpose.

On Windows, the folder should be under `C:\Program Files`, and the path must be complete, drive letter included:

```
C:\Program Files\Corp\cred-helper.cmd
```

Marisol moves the script out of Downloads on each machine and enters the new full path.